**The `ToolName(specifier)` rule format**

`ToolName(specifier)` is the permission rule format in Claude Code: a tool name followed by a tool-dependent specifier in parentheses.

```
Bash(npm run *)
```

The same format is accepted in `permissions.allow` and `permissions.deny` in settings, in the `/permissions` interface, in the `--allowedTools` and `--disallowedTools` CLI flags, in the Agent SDK's `allowedTools` and `disallowedTools` options, and in a skill's `allowed-tools` frontmatter. Of these, the `--allowedTools` flag is the one for pre-approving tools in a script.